**Q: New MCP tunnel integration. Which path, header and credentials?**

Use `/v1/tunnels` on Anthropic's Claude API. Two things go with the request. The first is the beta header:

```
anthropic-beta: mcp-tunnels-2026-06-22
```

The second is a WIF token, and it has to carry the scope `workspace:manage_tunnels`.

Don't mix these up with the values for the Admin API endpoint `GET /v1/organizations/tunnels/{tunnel_id}`, which uses `mcp-tunnels-2026-05-19` and `org:manage_tunnels`. That older endpoint is deprecated, `/v1/tunnels` supersedes it, and it will be removed after a migration window. Those older values are there for integrations that already exist, while new work takes the `2026-06-22` header and the workspace scope.